The endpoints listed under IAM actions let you script the Claude side of a customer-managed encryption key (CMEK) setup on Claude Platform on AWS. They take the place of the Claude Console steps for adding an AWS KMS key and attaching it to a workspace. Creating the key is a separate task done in AWS, and attaching a key can't be undone.